Messages between a coordinator and its subagents appear on the primary thread of a multiagent Claude Managed Agents session, in both directions. Someone who needs only that exchange can stay in the terminal view of the `ant` CLI's `ant beta:sessions connect <session-id>`, which follows the primary thread and no other. Seeing the remaining threads as well takes the browser viewer, opened with `ant beta:sessions connect <session-id> --web`.